**Our team built several design systems at claude.ai/design. Does each person have to move theirs into Claude, and do we need an admin for it?**

Neither. A design system is a reusable record of a company's colors, type and components, and one migration from standalone Claude Design (claude.ai/design) brings them into Claude for your whole organization. A single person runs it for everyone, starting from the Artifacts page, and that person doesn't have to be an owner. The originals in standalone Claude Design are left unchanged, but the standalone version is closing. Design systems in Claude are in beta on Pro, Max, Ultra, Team and Enterprise plans.